A two-person team running an audiobook service wants Anthropic to alert one URL when its storage bucket fails a check. Writing API calls for a one-time setup feels excessive.

The Claude Console can do it. Organization webhook endpoints, the URLs where Anthropic sends events about your organization, are in beta on the Claude API and are managed with the Admin API. Someone with the `admin` organization role can instead manage endpoints for encryption key events and customer-owned storage events on the **Organization** tab of the Webhooks page, at platform.claude.com/settings/webhooks.

Have a secure place ready for the signing secret, which the receiver uses to verify deliveries. The page shows it once, when you create the endpoint or replace its secret. An organization that has only customer-owned storage must first ask its Anthropic account team for access to organization webhooks.